Knowing how much a project spent on the Claude API is not the same as knowing what each completed task cost. The task count must be provided by the developer or read from the application's logs, and the spend is then divided by it. For the dollar side of that division, no new API calls are needed: in the `/claude-api cost-optimize` workflow it is taken from existing history, through Anthropic's usage and cost reports.